**Logging advice for preserved thinking: how do we tell an intended history change from a bug?**

Give compaction its own name in your logs. On Claude API models with preserved thinking (for example Claude Mythos 5.1 or Claude Sonnet 5.5), each `thinking` block is checked against the conversation prefix: the `system` prompt, the `tools` and all messages before the block. Compaction is the one sanctioned boundary where that prefix legitimately changes.

With that boundary labeled, anyone reading the logs can set it apart from accidental rewrites such as a re-rendered system prompt, a reminder that was injected and later stripped, or an old tool result trimmed after it was sent. Those edits lose the reasoning after the edit point or fail the request.